"I explain our programs to Claude again in every new chat," a development officer tells Priyanka, an Owner on her nonprofit's Claude account. The feature that keeps the organization's context between chats is memory, and it takes two switches. Priyanka turns it on for the organization under Organization settings > Capabilities. Each person then switches it on under Settings > Memory, and it stays off for that person until they do.

On Enterprise, retention should be settled before this step, since the retention setting affects memory. Memory isn't available with HIPAA or public-sector agreements. Deleting a chat doesn't delete what Claude remembered from it, though people can delete individual memories. Before turning memory off for the organization later, Priyanka should check Anthropic's memory article for what happens to saved memory.